A longtime home health aide distrusts chatbots and tells her niece that no machine will help her talk to a boss. The niece wonders whether people who feel that way ever get use out of such tools. Laura Liibbe, Senior Director of Product at the National Domestic Workers Alliance, reported on this from the beta of Ask Aya, the organization's Claude-based support tool. "Almost half of our beta testers came into testing very skeptical of AI," she said in Anthropic's case study, "and 50% left feeling more comfortable using Ask Aya than any other chatbot." She added that among participants who expressed low trust in AI, 93% took concrete workplace action after using Ask Aya. The beta involved 35 domestic workers who spoke English or Spanish.